An e-learning platform's developer finds security results that imply a sign-off her event store never captured.

The Compliance API's daily Security posture check has two Look into rows for this.

In row 10, the entry's `attestation` is present, and the store has no activity for the control, or every stored activity is older than `attested_at`.

In row 11, `status` is `failed` and `current_value` is `null`, while the newest stored activity is absent or has a value other than `control_failed`. The store lacks an attestation as Failed. Act once when `status` leaves `failed`.

Both rows follow the placeholder rules, where a placeholder stands in for the missing record. Read the Activity Feed again, then store and flag the placeholder only if nothing arrives within 15 days. On the first run, store it at once with no review.